**Q: A user reported they're on "Samsung Internet 21". How do I map that to a Chromium version when checking Zoom web SDK compatibility?**

Samsung Internet 21.0 is based on Chromium 111. The browser is Chromium-based but numbers its releases with its own versioning scheme, so its version doesn't match the Chromium version underneath.

The browser support reference for the Zoom Meeting SDK for Web, included in the Zoom plugin in the anthropics/knowledge-work-plugins repository, gives three mappings: Samsung Internet 20.0 is built on Chromium 106, version 21.0 on Chromium 111, and version 22.0 on Chromium 118.